A junior developer, Amara, is asked to build a reusable button for operations that an email assistant suggests. She is unsure what the parent should pass in and what the button should hand back.

The `ActionButton` component in the Actions Specification (v2) of the Claude Agent SDK email-agent demo answers both questions. It lives in `client/components/ActionButton.tsx` and displays one action instance, a one-click operation whose parameters the agent has already filled in. Its TypeScript props are:

```typescript
interface ActionButtonProps {
  action: ActionInstance;
  onExecute: (instanceId: string) => void;
  loading?: boolean;
}
```

`action` and `onExecute` are required, while `loading` is optional. The click handler passes up only the identifier:

```typescript
onClick={() => onExecute(action.instanceId)}
```

Amara's parent component therefore receives a string, not the whole action object.